Splunk, Snowflake, Sentry, Raindrop, Pydantic Logfire, PostHog, New Relic, Mixpanel, LangSmith and Langfuse accept OpenTelemetry traces from the Claude API and the Anthropic SDK as Anthropic partners. Nine more complete the group of 19: Honeycomb, Grafana Cloud, Elastic, Dynatrace, Datadog, Databricks, Braintrust, Arize AI and Amazon CloudWatch Omni. Traces, which are full records of individual requests, can also go to any other platform that accepts the OpenTelemetry Protocol (OTLP).